**Three pairs of files compared in the Chat SDK × Claude Managed Agents quickstart**

Several files in `managed-agents/chat-sdk`, the browser research analyst in the anthropics/claude-quickstarts repository, sit beside a neighbor with a related job. The app combines Vercel's Chat SDK with Claude Managed Agents, Anthropic's hosted agents.

| Pair | First file | Second file |
|---|---|---|
| Agent setup | `setup/create-agent.ts`: one-time provisioning of the analyst agent and its environment | `setup/update-agent.ts`: pushes the edited config onto the existing agent as a new version |
| Server | `src/app.ts`: the platform-neutral API core | `src/main.ts`: the local Node host |
| Output | `src/card.tsx`: the "brief ready" JSX card and its web fallback | `src/brief.ts`: shared card and trace formats |

The setup pair differs in timing. Creation happens once, through `npm run setup`, and repeating it would produce a duplicate agent. Updating, through `npm run update-agent`, follows each edit of `setup/agent-config.ts` and keeps the same agent.

For the server pair, the difference is portability. `src/app.ts` holds the routes `/api/chat`, `/api/sessions`, `/api/history` and `/api/activity` without being tied to a platform. `src/main.ts` is the local arrangement, in which one Node process serves the chat page together with that API core.

The output pair separates one card from the formats that both sides use. `src/card.tsx` defines the card announcing that a brief is ready. `src/brief.ts` is shared: it sets out the card and trace formats that the server writes and the page renders, a trace being the collapsible record of a turn's tool calls.